**Q: I'm new to the Claude API and building a little dashboard from `GET /v1/organizations/rate_limits`. Each entry has a `group` with a `type` like `token_count` or `skills`. What do those labels refer to?**

`group.type` tells you which part of the API the entry's limits cover. There are six possible values:

- `model_group`: a family of models
- `batch`: the Message Batches API
- `token_count`: the Token Count API
- `files`: the Files API
- `skills`: the Skills API
- `web_search`: the Messages API web search tool

For dashboard labels, note that `model_group` groups carry a human-readable `display_name`, while the other five group objects have just `type` and `id`. You can use the mapping above to name those rows.